Joe Tustin, Principal Technologist for Applied AI at Cyera, described what employees discover about their own roles when they use Claude: "it's not that it was never part of their job, but that they never had time to do that part of their job." He also said he thinks people enjoy it a lot more once they reach the point of creating things because they are having fun.